A patent-research assistant keeps conversations open for days. It runs on Claude Fable 5.2 with the advisor tool (beta), in which a second model advises the working model. A developer swapped the advisor from `claude-fable-5-2` to `claude-mythos-5-2`. New chats worked, but resumed ones returned a 400 error.

The advisor's `model` is part of `tools`. Claude Fable 5.2 and Claude Mythos 5.2 run a prefix check, which tests whether anything before a thinking block, including `tools`, has changed since the model produced that block. Sending earlier thinking blocks back after the swap fails the check. Make the change in new conversations.

When an open conversation has to continue, send the `thinking-binding-controls-2026-08-01` beta header and set `thinking.block_binding.prefix_mismatch_behavior` to `"drop_block"`. The affected thinking blocks are then dropped and the request continues. This setting is a stopgap, since dropping blocks can raise output tokens.